Two founders of an online shop have separate problems on the same afternoon. One cannot settle on the look of the checkout button. The other is piecing together a database query about customers.

Both can use the Playground plugin from the Claude marketplace, which generates playgrounds: interactive single-file HTML explorers with controls and a live preview. Two of its six built-in templates match their tasks. Design Playground is for exploring visual components such as buttons, cards and typography. Data Explorer is for constructing SQL queries, API calls and regex patterns.

The skill is invoked with `/playground` followed by the subject. The plugin's listing gives an example prompt that suits each founder:

```
/playground create a playground for button design styles
/playground build a SQL query explorer for my users table
```